**Scroll, then show the new viewport in one reply**

After a `scroll` call, Claude may need a look at what came into view. Your executor, the code that runs Claude's browser calls, can capture the viewport and return it next to the text acknowledgment, so no follow-up `screenshot` request is needed. This shortcut is unavailable for `switch_tab`, `new_tab`, `close_tab`, and `list_tabs`, whose results are exactly one `browser_state` block. The capture travels as an `image` block, one of only three content types (with `text` and `browser_state`) that a member `tool_result` accepts in the browser use tool, `browser_toolset_20260801`.